**Decision Guide: Finding the Math Prerequisite in k12-lesson-differentiation**

Anthropic's `k12-lesson-differentiation` skill grounds its Below-tier math scaffolds in a prerequisite, meaning the earlier standard or concept that the grade-level work depends on. Its math reference, `references/math.md`, has Claude first determine which framework the teacher's standard belongs to, then run a three-step fallback chain, stopping at the first step that yields a result.

**Does the Learning Commons Knowledge Graph return a predecessor standard for the teacher's framework?**
Claude calls `find_standards_progression_from_standard` with the teacher's standard code. If a predecessor comes back, it is used verbatim and the chain ends. This is the preferred path whether the framework is Common Core (CCSS), TEKS in Texas, or another state system.

**If not, is there a close Common Core prerequisite?**
This step is the partial match. Because the teacher's framework has no exact equivalent, Claude presents the closest Common Core prerequisite standard or standards as a CCSS proxy. It also uses their learning components, which break a standard into smaller sub-skills, to pick the specific prior sub-skill that the Below-tier scaffold builds from.

**If no CCSS analog exists, what remains?**
The concept-level fallback describes the prerequisite in plain language, following this template:

> "Prerequisite concept: [description] — specific standard not available for this state framework."

**Recording the result**
The teacher plan has a line called "Grounded in prerequisite", and it must reflect which of the three paths was taken. That line may never be blank or generic. The stated reason is that a concept-level description is always achievable even when a standard code is not.